**Fingerprint command prints nothing for one tunnel install. Now what?**

*Checking a Claude Enterprise MCP tunnel. One install gives empty output, and another gives a fingerprint our Owner can't find on the tunnel's page.*

Ask whether each of those installs has ever connected to this tunnel. If it has, both results are handled the same way: pull the old certificate authority (CA) fingerprint from your records and add it to the list of CAs you expect. That applies to an install that prints nothing and to one whose fingerprint an Owner doesn't find under **Certificates**. A proxy can be using an old CA that the command doesn't show, which is why the records matter here. The Owner helps with this step, since it depends on what **Certificates** lists.